**`tool_name`, `title`, `description`, `annotations` and `input_schema` in Ruby MCP tools**

`tool_name`, `title`, `description`, `annotations` and `input_schema` are class-level declarations that a tool class uses to describe itself in the Ruby Model Context Protocol (MCP) SDK. They sit in the body of a subclass of `MCP::Tool`. The weather alerts tool uses them like this, where `WEATHER_TOOL_ANNOTATIONS` is a hash of the four annotation hints:

```ruby
WEATHER_TOOL_ANNOTATIONS = {
  read_only_hint: true,
  destructive_hint: false,
  idempotent_hint: true,
  open_world_hint: true
}.freeze

class GetAlerts < MCP::Tool
  tool_name "get_alerts"
  title "Get Weather Alerts"
  description "Get weather alerts for a US state."
  annotations(**WEATHER_TOOL_ANNOTATIONS)
  input_schema(
    properties: {
      state: { type: "string", minLength: 2, maxLength: 2 }
    },
    required: ["state"]
  )
end
```